**Q: A colleague told me Claude can sit in our Slack incident channel as its own member and take the first pass on incidents. Is that accurate?**

Yes, through Claude Tag. Anthropic's AI-native SDLC playbook of August 21, 2026 describes Claude Tag as currently available in Slack, where it makes Claude a member of channels under its own identity. Each new incident gets a first responder, anyone in the channel can guide and action the response, and the channel history adds to auditability.

In the playbook's on-call pattern, Claude uses its MCP access to verify that the affected metric is back at baseline and confirms this in the thread. It also writes the post-mortem to a version-controlled lessons file that future investigations can read.